**Two PDFs, same file size, different bills. What is Claude charging for?**

*I sent two 3 MB PDFs through the Claude API and one used far more input tokens. Is there a per-megabyte document fee I missed?*

There is no such fee. Claude bills a PDF at standard API pricing and adds no PDF-specific charge, so what you pay follows the token count. That count depends on two things: the total text extracted from the document and the number of pages. Two files of equal size on disk can differ on both, for example a short brochure versus a long, text-heavy manual. Compare their page counts and text density, and check `input_tokens` in each response's `usage` object to see what each request consumed.